Weak prompting is one of the common causes to check when Claude, used through the Claude API, makes fewer parallel tool calls than expected. Claude 4 and later models call tools in parallel by default when a request benefits from it, but default prompting might not be sufficient. The remedy is the stronger system prompt wrapped in `<use_parallel_tool_calls>` tags, which opens with this instruction:

```text
For maximum efficiency, whenever you perform multiple independent operations, invoke all relevant tools simultaneously rather than sequentially. Prioritize calling tools in parallel whenever possible.
```